`rendering/claude-artifact.md` is a rendering file in the `k12-check-for-understanding` skill, which Anthropic publishes in the GitHub repository anthropics/k12-teacher-skills. The skill builds a check for understanding, a 1–3 item formative check for a math standard, along with a teacher guide. The file applies when Step 5 of the skill found a **Slides** type. Under its instructions, the check becomes a slide deck that the teacher projects, and the teacher guide becomes a Claude Doc.